# Review comments on a Claude Enterprise skills rollout plan

An admin drafted a plan for opening up skill sharing in a Claude Enterprise organization that uses custom roles. Each quoted line is followed by the reviewer's comment.

> "Set Publishing to 'Open.' An owner will check items before people get them."

These two sentences conflict. Under "Open," whatever a user publishes enters the organization library immediately, without review, and everyone in the organization can get it. If an owner should look at each skill and plugin first, the setting is "Requires review."

> "Group sharing needs only the organization's Share with groups toggle."

Two pieces are missing. An admin has to turn on **Share resources with this group** in each receiving group's visibility settings. Because we use custom roles, the sharing users' role also needs the **Share skills with groups** capability.

> "Security scanning is on by default, so skip it."

The default applies, where scanning is available, to Enterprise organizations that haven't set it. If someone here turned it off earlier, that choice was kept. Verify in Organization settings > Plugins & skills on the "Policy" tab, and turn on **Skill and plugin security scanning** if it is off. We can also decide who scanning applies to by enabling the capability of the same name for the roles that should have access. Scanning is unavailable with CMEK, ZDR, or HIPAA configurations.

> "Authors can unblock their own skills."

Most can't. A skill blocked for malicious content can be overridden by its uploader only if that person is an Owner, a Primary Owner, or holds a role whose Libraries permission is "Can manage."